A hotel lobby kiosk answers guests' typed questions, and the most common one is about the weather outside. Its developer wants an answer based on a live lookup, shown on screen as it is written, so that the guest is not left staring at a blank display.

The Anthropic Python SDK does this by combining a streaming Messages API call with the web search tool. This example uses Claude Opus 5.6:

```python
client = anthropic.Anthropic()

with client.messages.stream(
    model="claude-opus-5-6",
    max_tokens=1024,
    tools=[{"type": "web_search_20250305", "name": "web_search", "max_uses": 5}],
    messages=[
        {"role": "user", "content": "What is the weather like in New York City today?"}
    ],
) as stream:
    for text in stream.text_stream:
        print(text, end="", flush=True)
```

The `with` block opens the stream, and the `tools` entry gives Claude access to web search. Looping over `stream.text_stream` yields the text in pieces, and `end=""` with `flush=True` prints each piece immediately without adding line breaks.